Two agents work on a mobile app's release notes: a writer drafts them, and a script in its sandbox hands the draft to an editor agent by calling the Claude API. That handoff has to leave the sandbox.

For `limited` cloud sandboxes in Claude Managed Agents (beta), calls that pass work between agents can be replaced with multiagent orchestration. The option comes with conditions the team should confirm first:

- The agents can run in the session's organization, the one that runs the session.
- They can safely share a single sandbox, including its files and its vault credentials.

If the editor agent must stay in a different organization, or shouldn't have access to the writer's files and credentials, orchestration doesn't fit. The team then picks another route: a narrow custom tool that its application runs and whose input it checks, or a call from its own machine, CI or servers.